Recovering after an error and continuing to work until a goal is complete are abilities that, together with reasoning autonomously and selecting tools, give AI agents their power. It is the combination of these capacities that accounts for the strength of such systems, in the view that Anthropic sets out in its guide "Building Effective AI Agents."